Inserting the current time or a request ID into a system prompt gives every Claude API call a different prefix, and prompt caching needs the beginning of the prompt to be byte-for-byte identical to a recent request. Per-request values belong in the new `user` message, while the `system` text stays the same bytes on each turn. Cache diagnostics, which compares consecutive requests, labels this problem with the miss reason type `system_changed`.